**Two quirks of `"summarized"` on Claude Opus 5.6 and Claude Sonnet 5.6**

`"summarized"`, a value of `display` in the Claude API's `thinking` parameter, asks for a summary of Claude's reasoning. On Claude Opus 5.6 and Claude Sonnet 5.6 it comes with two behaviors to plan for. First, a thinking block can be empty even in a response that ends normally. Second, a streamed summary is delivered only after the reasoning has finished, and no request setting alters that timing, so the stream should be kept open.